**Same thread request succeeds on one model and fails on another**

Q: Our message thread request with `compact_20260112` runs fine on `claude-opus-5-6`. Pointed at Claude Sonnet 4.5, it returns 400. I assumed compaction was an API-level feature that works with any model.

A: Support depends on the model. Threshold compaction, the beta feature where the Claude API summarizes older context once input tokens reach a trigger, is unavailable on Claude Opus 4.5, Claude Sonnet 4.5, and Claude Haiku 4.5. A request that carries the `compact_20260112` edit returns a 400 error on those three models.

A message thread that relies on this edit needs a supporting model. Examples include `claude-opus-5-6`, `claude-sonnet-5-6`, `claude-haiku-5-5`, `claude-opus-4-6`, and `claude-sonnet-4-6`.